**I look after several organizations in our Claude for Government tenant. Is there one place to see what they all use and what it costs?**

Yes. The **Analytics** page in the tenant admin portal of Claude for Government shows usage and estimated spend across your whole tenant. You can break the figures down by organization, member, product, or model, and download them as CSV files. The page is in beta.

It's built for tenant administrators who report across the organizations in their tenant. A colleague who manages just one organization should use a different page with the same name: **Analytics** in the organization admin portal.